Eval resolution is a requirement separate from eval correctness. The correctness checks cover task design (the cases), harness design (the scaffolding), metrics hygiene (cost and latency measurement) and grader design (the scoring). An eval comparing Claude API models, prompts or configurations can pass every one of those and remain useless for the decision at hand. It also has to be able to see the effect in question, and resolution is the ability to detect a change of that size.